**Which Zoom Web SDK error leads to which breakout-room alert**

"Only host/co-host can assign participants" is the alert shown when the phrase "not host" appears in the `errorMessage` of a failed `assignUserToBreakoutRoom` call. "Breakout rooms not enabled for this meeting" is shown when "not support" appears in the `errorMessage` of a failed `createBreakoutRoom` call. The tests for the two phrases are:

```javascript
error.errorMessage.includes('not host')     // case 'assignUserToBreakoutRoom'
error.errorMessage.includes('not support')  // case 'createBreakoutRoom'
```

Both pairings come from `handleBreakoutError`, the example handler in the breakout-rooms reference of the Zoom plugin for Claude, in anthropics/knowledge-work-plugins.